When choosing the role that deploys the CloudFormation or Terraform file for customer-owned storage on Amazon S3 (part of the Enterprise Frontier Safeguards beta), check its name and path first. The bucket policy that the file creates shuts out IAM roles whose names begin with one particular prefix, and only that setup's own roles are spared. The same check applies to every other role of yours. The string to keep out of role names and paths is `anthropic-efs-`.